A friend pastes the address of Ingrid's page on Claude into a group chat for their knitting club. The small card that appears shows her handle and two of her projects, but not the headshot she uploaded.

The card is the link preview of a public Claude profile. It can show the owner's name, username, view and artifact counts, and up to two artifacts, the things she made in Claude and added to the profile. It can show an avatar she chose, but never a photo she uploaded. For a picture to be eligible, Ingrid clicks her picture and chooses an avatar, which also becomes her Claude account photo.

Other apps may keep a preview after she changes the profile or makes it private. Profiles are in beta on Ultra plans, and going public requires a Pro, Max, or Ultra plan and isn't available in all regions.